**Async tools: eligible tool types**

Async tools in the Claude API let an application answer a slow call with a running result and deliver the output later, on models that support the feature. A call qualifies only if its tool is a custom tool that the request defines. Calls to these tools can't be async:

- Server tools
- Tools of the MCP connector
- Anthropic-schema client tools, such as the bash, text editor, memory or computer use tool
- The wait tool itself